**`bash` approvals don't pause the shell**

`bash` calls can require confirmation in Claude Managed Agents (beta): the call's event has `evaluated_permission` set to `ask`, and the client replies with a `user.tool_confirmation` event. In a session with async tools, a call that waits on you doesn't stop the agent's other work. The shell's state can therefore differ between the moment the call is proposed and the moment you approve it, and a confirming client should expect such changes.